# NPM or CDN: Two Ways to Load the Zoom Video SDK for Web

The partner-built Zoom plugin for Claude, in the repository anthropics/knowledge-work-plugins, documents two ways to load the Zoom Video SDK for Web into a page. NPM is the recommended one, and the CDN (Zoom's hosted script at `source.zoom.us`) is listed as a fallback strategy.

| | NPM with a bundler | CDN without a bundler |
|---|---|---|
| Getting the SDK | `npm install @zoom/videosdk` | A script from `source.zoom.us` |
| Getting `ZoomVideo` | `import ZoomVideo from '@zoom/videosdk'` | `const ZoomVideo = WebVideoSDK.default;` |

The names differ. The CDN build exports a global called `WebVideoSDK`, not `ZoomVideo`, and the code must read its `.default` property.

Delivery is a CDN concern. Some networks and ad blockers can block `source.zoom.us`. In managed environments the plugin's reference prefers allowlisting the domain. Mirroring or self-hosting should be considered only if it is permitted and the versions can be kept in sync, and the local copy must be updated when new SDK versions are released:

```bash
curl "https://source.zoom.us/videosdk/zoom-video-1.12.0.min.js" -o public/js/zoom-video-sdk.min.js
```

```html
<script src="js/zoom-video-sdk.min.js"></script>
```

Timing is a second CDN concern. Code in a `<script type="module">` tag may run before the SDK has loaded, which is a race condition. The plugin's remedy is a helper, awaited before `createClient()`, that checks for the global every 100 ms and rejects after a default timeout of 10000 ms:

```javascript
function waitForSDK(timeout = 10000) {
  return new Promise((resolve, reject) => {
    if (typeof WebVideoSDK !== 'undefined') {
      resolve();
      return;
    }
    const start = Date.now();
    const check = setInterval(() => {
      if (typeof WebVideoSDK !== 'undefined') {
        clearInterval(check);
        resolve();
      } else if (Date.now() - start > timeout) {
        clearInterval(check);
        reject(new Error('SDK failed to load'));
      }
    }, 100);
  });
}

await waitForSDK();
const ZoomVideo = WebVideoSDK.default;
const client = ZoomVideo.createClient();
```